**Q: Could an admin word a question cleverly and get Ask Claude in Claude for Government to look at someone else's organization?**

No. Ask Claude, the question panel in the Claude for Government admin portal, has a limit that applies to every question: it can't point Claude at an organization that the asking administrator doesn't administer, and it can't point Claude at another tenant.

What Claude can reach follows the asker's own administrative scope. A tenant administrator can ask about any of their own organizations, but an organization outside what they administer, or a different tenant, stays out of reach.